**Q: How do I send a Claude artifact to someone else?**

It takes four steps in Claude on the web or Claude Desktop:

1. Open the artifact and click "Share."
2. If you're on a Team or Enterprise plan, add people from your organization and pick an access level for each of them. On Enterprise plans, you can add groups as well.
3. Under **Who has access**, choose who else is allowed to open it.
4. Copy the link and send it to them.

Step 2 applies only to Team and Enterprise plans. If your artifact shows "Publish" or "Share & copy link" where you expected "Share," it's a legacy artifact and follows a different process.